**What `ant auth print-credentials --access-token` provides**

`ant auth print-credentials --access-token` is a command of `ant`, Anthropic's CLI, that outputs an access token for raw HTTP calls to the Claude API. In a cURL request, shell command substitution with `$(...)` places that output after the word `Bearer` in the `Authorization` header, so the token doesn't have to be typed into the command by hand:

```bash
-H "Authorization: Bearer $(ant auth print-credentials --access-token)"
```